`workspace_id` inside a federation profile file matters when the profile's Workload Identity Federation rule is not limited to a single workspace. For a rule that covers all workspaces, or more than one, this setting tells the Anthropic Terraform provider which workspace to use on the Claude API. The profile file is the one saved as `configs/<name>.json` in the configuration directory, alongside its references to the rule, service account, organization and token file.